Anthropic's `inference_geo` pricing, 1.1x the standard rate for `"us"` on Claude 4.6 and later models and standard pricing for `"global"`, applies by platform:

| Platform | Covered by this pricing |
| --- | --- |
| Claude API (first-party) | Yes |
| Claude Platform on AWS | Yes |
| Claude Models on Google Cloud (Anthropic managed) | Yes |
| Claude Models on Google Cloud (Google managed) | No, own regional pricing |
| Amazon Bedrock | No, own regional pricing |

The last two are partner-operated platforms.